The organization, a workspace agent scope and a channel agent scope are the three places where a policy bundle can be attached for the @Claude chat agent. An administrator can attach the same bundle to several of these scopes, or attach several different bundles to one scope. In the `config-guide` skill of `claude-tag-troubleshoot` (GitHub repository `anthropics/claude-tag-plugins`), the attachment is called binding, and the bundle that gets bound is an identity profile.